A managed settings file installed on developers' computers has no effect on Claude Code cloud sessions, so keys such as `forceLoginMethod` or `allowedProviders` deployed that way don't carry over to them. For a Claude Enterprise organization that plans to use cloud sessions under the unified HIPAA configuration, the same keys need to be entered in a second place. That task falls to an Owner, who sets the cloud session policy, with the keys from the file included, in server-managed settings.